Standard JSON Schema is the language for describing the shape of Claude API structured outputs, the feature that makes Claude's responses follow a defined structure. Support comes with two qualifications. Schemas are subject to JSON Schema limitations set by the platform, and they are also subject to complexity limits. A schema sent in `output_config.format` should be reviewed against both, even when it is a correct JSON Schema document.